**Why `LANG=C touch` prompts but `LANG=C cp` doesn't**

A Claude Code session can run `cp` behind `LANG=C` without asking, then stop for approval when the same prefix precedes `touch`. This is how `acceptEdits` mode works on your computer. For paths in the working directory or `additionalDirectories`, safe environment variables (`LANG=C`, `NO_COLOR=1`) and process wrappers (`timeout`, `nice`, `nohup`) don't cancel auto-approval of `cp`, `mv`, `sed`, `mkdir`, `rm`, or `rmdir`. Only plain file paths keep `touch` auto-approved; adding an option, a glob, or a prefix such as `timeout 5` can bring back the prompt.